`workspace_id` in the provider block acts as a check when Anthropic's Terraform provider (beta) manages Managed Agents resources in a newly created workspace: the provider stops if the credential acts anywhere else. The new workspace and its Managed Agents resources need two configurations, because the provider signs in before planning and the credential decides the workspace. The second configuration runs with a credential for the new workspace and uses a block like this one, with both variables declared.

```hcl
provider "anthropic" {
  organization_id = var.organization_id
  workspace_id    = var.workspace_id
}
```